`aws-external-anthropic:UpdateMemoryStore` authorizes five routes for a Claude Managed Agents memory store on Claude Platform on AWS:

```text
POST   /v1/memory_stores/{id}
POST   /v1/memory_stores/{id}/memories
POST   /v1/memory_stores/{id}/memories/{id}
DELETE /v1/memory_stores/{id}/memories/{id}
POST   /v1/memory_stores/{id}/memory_versions/{id}/redact
```

Because one AWS IAM action covers the whole list, any principal that may write memories is also able to delete memories and to redact memory versions.